New volunteers at a community radio station keep getting lost partway through the Claude Code slash command that Hana wrote to publish the weekly schedule. They cannot tell which step they are on or what remains.

For multi-step slash commands, the advanced-workflows.md reference in the plugin-dev plugin's command-development skill (anthropics/claude-plugins-official) lists five workflow design best practices:

1. **Clear progression**: number the steps and show the current position.
2. **Explicit state**: don't rely on implicit state.
3. **User control**: provide decision points.
4. **Error recovery**: handle failures gracefully.
5. **Progress indication**: show what's done and what's pending.

Hana applies them directly. She numbers each step, has the command list finished and pending steps, and writes the workflow's state down explicitly. Before publishing, she adds a point where the volunteer chooses whether to continue, and she spells out what the command does when a step fails.